# Decision guide: footers, notes and flags in `k12-lesson-plan-creation`

The file `learning-commons-kg.md` in Anthropic's k12-teacher-skills repository tells Claude what to do in several situations when the `k12-lesson-plan-creation` skill works with the Learning Commons Knowledge Graph, a connector for academic standards.

**The Knowledge Graph is connected and the lesson is English Language Arts (ELA) or Science.** Make the calls in sequence before drafting. The skill states, "Not calling when connected is a critical failure." The teacher should not receive a results summary in chat, since findings may surface only through the draft's one-line standard read-back.

**The Knowledge Graph is not connected and the lesson is ELA.** Draft from best knowledge and add the footer "Generated without the Learning Commons Knowledge Graph. Standards and misconceptions reflect general best practice."

**The Knowledge Graph is not connected and the lesson is Science.** Draft from best knowledge here as well, but use the Science wording, which names the OpenSciEd curriculum: "Generated without the Learning Commons Knowledge Graph. Standards and OpenSciEd alignment reflect general best practice."

**No standard is found for a Social Studies lesson.** Keep generating. Align the lesson to the most relevant state-specific standard from training knowledge and note briefly, "Standard lookup not available for [state/code]."

**An ELA lesson has an anchor text.** Whether the teacher or the Knowledge Graph identified the text, note whether its Lexile (a text complexity measure) sits in the correct grade-band range of the Common Core State Standards (CCSS). A text outside the band gets flagged. This check applies only if an anchor text has been identified.